One agreement from the advisor covers every later save in the same conversation, the proposed book from Step 4b among them, though each save is still named in the close of Step 6. To make that agreement unambiguous, the request is held until the saved-portfolio listing and security search are back, placed at the end of the message so a bare "yes" answers it, and followed by the end of Claude's turn. This ask-once timing for saves to the analytics platform is specified by the portfolio-rebalance-review skill in Anthropic's Claude for Financial Advisors plugin.